At a film production company, the server holding shooting schedules runs on a different machine from the gateway that receives Claude's tool calls. The developer wants the stretch between those two machines encrypted as well.

The gateway is the proxy of an MCP tunnel in Claude Enterprise. Encryption from Anthropic ends at this proxy, which decrypts each request and forwards it along a route to the MCP (Model Context Protocol) server. The route's scheme decides what happens on that last hop. With an `http://` route it is unencrypted, and the tunnel's TLS session does nothing for it, since that session covers only the hop from Anthropic to the proxy.

For encryption past the proxy, the developer should use an `https://` route. Such routes need a certificate authority (CA) setting in the proxy settings, so changing the scheme alone isn't enough.